**Q: Does legal-builder-hub start out with no registries until I add some, or is something watched out of the box?**

One registry is watched by default. The legal-builder-hub plugin, in Anthropic's GitHub repository anthropics/claude-for-legal, watches lpm-skills, located at github.com/legalopsconsulting/lpm-skills. A registry is a collection of community skills that the plugin browses and installs from. The lpm-skills registry covers legal project management and is practice-area agnostic, so it is not tied to one field such as privacy or litigation. To watch more than the default, add other registries with this command:

```
/legal-builder-hub:registry-browser
```